The on-demand webinar "Voice and Intelligence: Building the Human Interface for Customer Experience" lists, among the things viewers will learn, the use cases that Vapi and Claude are "uniquely suited for". Its claude.com page describes a range that runs from inbound support to outbound qualification and complex multi-step tasks. The claim of unique suitability is the page's own. Nikhil Gupta of Vapi and Marius Buleandra of Anthropic are the featured speakers.